**Got my WIF token. Is `Authorization` enough?**

*First attempt at calling the MCP Tunnels API. The bearer token is sorted. Also, could I reuse the same request setup for our Claude Enterprise tunnel?*

Two more headers are required on each request to `/v1/tunnels`, a version header and a beta header. The full set looks like this:

```
Authorization: Bearer <token>
anthropic-version: 2026-10-21
anthropic-beta: mcp-tunnels-2026-06-22
```

Here `<token>` is the access token exchanged through Workload Identity Federation (WIF), with the `workspace:manage_tunnels` scope.

On your second question, no. That token and those headers belong to MCP tunnels on Claude Platform, which are in research preview. A Claude Enterprise tunnel comes with tunnel credentials of its own.